**I'm new to tool use with Claude. What exactly goes inside `input_schema`?**

The `input_schema` section of a Claude tool specification describes your function's parameters, using standard JSON Schema format. For every argument you supply type information and a detailed description. Here is the `input_schema` of a `get_current_datetime` tool, taken from a Python schema dictionary:

```python
"input_schema": {
    "type": "object",
    "properties": {
        "date_format": {
            "type": "string",
            "description": "A string specifying the format of the returned datetime. Uses Python's strftime format codes.",
            "default": "%Y-%m-%d %H:%M:%S"
        }
    },
    "required": []
}
```

Each argument appears under `properties` with its type and description, and the `required` list names the arguments that must be supplied, which here is none of them.